Comparing many CAD variants later requires a record of each one's measurable properties. Mass, volume, bounding box and the parameter values behind a variant are all collected for that record, and so is anything else Autodesk Fusion computed for the model. This collection happens once per generated variant, after generation and before the handoff manifest is written. In Anthropic's Claude for Manufacturing plugin, it is Step 5 of the design-space-explore skill.